**Glossary: Task Metrics for a Customer Support Chatbot Built on Claude**

The builders of a Claude support chatbot agree on success criteria with their support team and express each one as a measurable benchmark. The criteria come in two families. *Task metrics* grade how well Claude performs the jobs assigned to it. *Business-impact metrics* (sentiment maintenance, deflection rate, customer satisfaction score and average handle time) grade what the chatbot does for the company. There are seven task metrics. Six are defined here, and the seventh, content generation effectiveness, covers generated items such as quotes.

**Citation provision relevance.** How often the chatbot offers links or sources, and how relevant they are. The goal is relevant sources in 80 percent of the interactions where more information could benefit the customer.

**Escalation efficiency.** Whether Claude recognizes a query that needs a human and escalates it appropriately. Conversations escalated correctly are compared with those that should have been escalated but were not. The goal is 95 percent accuracy or higher.

**Query comprehension accuracy.** Whether Claude interprets the inquiry correctly. Reviewers read a sample of conversations and check the customer's intent, the critical next steps and what a successful resolution would be. The goal is 95 percent or higher.

**Response accuracy.** Whether general company and product information is correct, judged against what Claude received in context. The goal is 100 percent.

**Response relevance.** How well a reply addresses the specific question or issue raised. LLM-based grading, in which a language model rates the replies, makes this practical at scale. The goal is 90 percent or above.

**Topic adherence.** Whether the chatbot stays on its subject, such as car insurance. The goal is 95 percent of responses directly related to that subject or to the customer's query.